**The feedback-survey transcript share in Claude Code 2.1.224**

The feedback-survey transcript share was widened in Claude Code 2.1.224. With the user's consent, it now also uploads the model settings of the last request. These are the system prompt, which includes the user's `CLAUDE.md` instructions, the tool definitions and the model parameters. Secrets are redacted as they were before the change. If the share is too large, the newly added fields are the first to be dropped.